**Q: Okay, say I've added AnythingMCP to Claude. What sort of thing would I even type?**

You ask in ordinary language. AnythingMCP turns business and open-data APIs into tools Claude can use, and its marketplace listing suggests five questions to try:

- "What is the 10-year Bund yield today?"
- "Is DE811569869 a valid EU VAT number?"
- "Show my open weclapp quotations older than two weeks."
- "Which Etsy listings sold last week?"
- "Any active civil-protection warnings in Germany right now?"

The examples mix lookups of public information, such as the Bund yield and the warnings, with questions about your own business records in weclapp and Etsy.